Multipart uploads to Zoom Revenue Accelerator involve two POST endpoints. Initiating and completing the upload goes through `/zra/files/multipart/upload_events` (`InitiateAndCompleteAMultipartUpload`), while uploading the multipart file itself goes to `/zra/files/multipart`. A third endpoint, POST `/zra/files`, also uploads a file, and the endpoint inventory in the partner-built Zoom plugin for Claude gives its operation ID as `UploadZraFile`.